**Reading an `/oss-review` memo from top to bottom**

The `/oss-review` skill, part of the ip-legal plugin in Anthropic's claude-for-legal repository, delivers its open source license findings in a fixed memo template. Several parts draw on the practice profile, the team's configuration file written by the plugin's cold-start interview.

A work-product header comes first. The memo and the dependency list behind it may be privileged, confidential, or both, so circulation stays within the privilege circle. The header is stripped before any external delivery, and attaching the memo to an engineering ticket outside the privilege circle counts as one.

Next are the review date, the scope and the deployment model. The bottom line follows in two sentences: can this ship, and what has to happen first? It carries counts by classification and by severity and names the approver.

```markdown
**Issues:** [N]🔴 [N]🟠 [N]🟡 [N]🟢

**Approval needed from:** [name, per practice profile]
```

Top-of-memo flags come after that. Step 5 of the skill lists five failure modes to call out: unknown licenses, license files that conflict with file headers, incompatible combinations, non-OSI licenses posing as open source, and license changes. Per-package blocks follow, grouped by severity.

The jurisdiction note warns that enforceability varies. It says that AGPL's network trigger has not been broadly tested in court, that GPL-3.0's patent clause reads differently under US versus EU patent law, and that public-domain dedications are not universally recognized. Here the memo states the governing-law choice for any downstream distribution, such as vendor agreements incorporating the code, and flags jurisdictions the practice profile marks as escalate.

An outbound check appears if applicable, and approval routing from the practice profile is the template's last part.